Ravio, by the account in its Claude marketplace listing, supplies People and Reward teams with trusted compensation benchmarks. The listing says these benchmarks are built from live employee records, and that the records are synced directly from companies' own HR systems. Ravio also claims there is "a transparent methodology behind every insight". The Ravio MCP is the integration that connects Claude to this benchmark data.